Omar's script builds a lookup from Claude model names to their limits. It crashes partway through when it tries to loop over a missing list, and on a partner's organization it produces a different set of names than on his own.

Both symptoms trace back to the `models` field in the response of the Claude API endpoint `GET /v1/organizations/rate_limits`. The field lists the model names, including aliases, that an entry's limits apply to. It is `null` whenever `group.type` is not `model_group`, as with entries for the Files API or the web search tool. Omar can skip those entries or request only model families with `group_type=model_group`.

The differing names are expected. The list covers the models that the organization has access to, so it can differ between organizations, and the lookup should be built separately for each one.